The rule that cost grows roughly linearly with input sessions gives only an estimate for a dream, the research preview memory-curation job in Claude Managed Agents. Exact billed totals are found on the dream resource itself. This Python polling loop prints the input token count as the job progresses:

```python
while dream.status in ("pending", "running"):
    time.sleep(10)
    dream = client.beta.dreams.retrieve(dream.id)
    print(f"status={dream.status} input_tokens={dream.usage.input_tokens}")
```

The field being read is `usage`; C# and Go code refers to it as `Usage`.